The supervisor of a department store's contact center notices that most calls ask where a package is or which size to order. He wants to know which questions could be automated and what happens to the hard ones.

Anthropic's Enterprise AI Transformation Guide for Retail covers this in its AI-powered customer service and support pilot. Virtual assistants handle routine customer inquiries, and the guide lists six kinds: order tracking and status; product information and sizing guidance; store locations and inventory availability; return policies and initiation; account management; and gift card inquiries.

Complex issues route to human agents. The supervisor can sort his call types along that line: package and sizing questions go to the virtual assistant, while complicated cases reach his staff. The guide says representatives then focus on complex, high-value interactions.